The Lumonic plugin, according to its Claude marketplace listing, supports seven kinds of work on portfolio monitoring and reporting data. It can be used to discover entities, fields, dimensions, and metrics; build portfolio tables; summarize reporting status; identify missing submissions; validate LX expressions; generate refreshable Excel formulas; and inspect source context or traceback links. These tasks run only on the Lumonic data that the authenticated user is allowed to see.